`AWS_ACCOUNT_ID` replaces the literal AWS account number in the `--agent-arn` flag of `agent-builder.yml`, a GitHub Actions workflow in Anthropic's archived riv2025-long-horizon-coding-agent-demo. The repository's LEARNINGS.md offers two ways to supply the value. One is to add it as a repository variable. The other is to derive it at runtime with the AWS CLI:

```bash
AWS_ACCOUNT_ID=$(aws sts get-caller-identity --query Account --output text)
```